**Self-check quiz: limits in Claude Managed Agents**

Decide on an answer before reading each explanation. All questions concern the Claude Managed Agents beta.

**1. A sandbox was created on March 1 and used daily. Are its files available on April 15?**
No. Sandbox state lasts 30 days from creation, however active the session is. Past that point files and installed tools are unrecoverable, and a resumed session gets a fresh sandbox. Anything important should have been written to outputs by the agent in time.

**2. Which stops sooner on `user.interrupt`: a model response or a tool call?**
A model response in progress stops immediately. While tool calls are running, the interrupt can need more time to apply.

**3. May this Python loop be used in a session that defines one custom tool?**

```python
with client.beta.sessions.events.stream(session.id) as stream:
    for event in stream:
        if event.type == "session.status_idle" and (stop_reason := event.stop_reason):
            match stop_reason.type:
                case "requires_action":
                    for event_id in stop_reason.event_ids:
                        client.beta.sessions.events.send(
                            session.id,
                            events=[{
                                "type": "user.tool_confirmation",
                                "tool_use_id": event_id,
                                "result": "allow",
                            }],
                        )
                case "end_turn":
                    break
```

No. The loop allows every call listed in `stop_reason.event_ids` whenever the session idles with `requires_action`, and it exits on `end_turn`. It is meant only for sessions that have no custom tools and do not run in a self-hosted sandbox.

**4. A small loop matches only `agent.custom_tool_use`. What does it miss?**
It never answers confirmations for built-in tools or MCP tools, and it has no handling for a dropped stream or a restart.

**5. How can a Go service get reconnection without writing it?**
The SDK's tool runners reconnect for you and are worth considering for production in Python, TypeScript, or Go. Otherwise you reconnect in your own code.